Late in a busy month, a quiz-generation tool for teachers starts getting HTTP 429 on every call to Claude. The retry loop backs off for hours with no success.

When backoff never clears a 429 on Claude Platform on AWS, the organization may have hit its tier's monthly spend cap. The Start, Build, and Scale usage tiers each carry one, and once usage for the calendar month reaches it, API requests fail with HTTP 429. Retries can't succeed until 00:00 UTC on the first day of the next month, or until the organization moves to a higher tier.

Waiting isn't acceptable during exam season, so the developer requests a higher tier, which raises the cap and restores access sooner. With the Admin role, he clicks **Request higher limits** at `platform.claude.com/spending/rate-limits` and states the need for a higher tier in the reason field.